**Keeping skills in a bucket on Managed Agents 0.20.0**

Moving skill storage to a bucket is a change to postpone while a return to an older release of self-hosted Claude Managed Agents is still possible. Release 0.18.0 and those before it no longer start on a database once servers have run with that configuration. Commit to 0.20.0 first, and only then turn on the setting that places skills in a bucket, `skills.store`.